**Q: What's the difference between `phone:write` and `phone:write:admin` in Zoom?**

The two descriptions differ in whose data is covered. The classic OAuth scopes reference in the Zoom plugin's `oauth` skill (`partner-built/zoom-plugin` in the `anthropics/knowledge-work-plugins` repository) describes `phone:write` as "View and manage your phone information". It describes `phone:write:admin` as "View and manage all users' phone information". A scope is a named permission tied to a set of APIs, and the reference lists those associated APIs under each scope. The list for `phone:write:admin` is far longer, and it includes APIs for call queues, devices, phone sites and phone roles that do not appear under `phone:write`.